How can a woodworking cut-list app get Claude Opus 5.6 to handle every job the way the shop does, subtracting the saw blade's width for each cut before counting pieces? The developer has described the rule in a paragraph and wants the model's working to follow it more closely.

Worked examples fit here. Multishot prompting means placing several examples in the prompt, and on current Claude models, including Claude Opus 5.6, those examples shape how Claude approaches similar problems in its own thinking blocks, the parts of a response that hold its reasoning. Each example has three parts: the problem, the method to apply, and the expected answer.

```text
Problem: How many 300 mm pieces fit in a 1,000 mm board with a 3 mm blade?
Method: Add the blade width to each piece, then divide and round down.
Expected answer: 3
```

The developer adds more examples in the same shape.